**Q: If openpyxl is missing, the tres-export-3rd-party-contacts skill has Claude stop rather than install it for me, right?**

Right. This TRES Finance plugin skill builds its XLSX workbook in Python with the library pinned at `openpyxl==3.1.5`. When the library is not installed, the skill tells Claude to stop and show a message saying that openpyxl is not installed and asking you to run this command:

```
python3 -m venv .venv && .venv/bin/pip install openpyxl==3.1.5
```

The command creates a virtual environment in `.venv` and installs version 3.1.5 of openpyxl into it. Running it is left to you.